The Descript plugin listing in the Claude marketplace suggests four prompts under "Try asking" for this video and podcast editor. They are "Remove the ums and long pauses, then cut this to 3 minutes," "Find the three best moments in this interview and make vertical clips with captions," "Make a 30-second promo from my footage, with music and b-roll," and "Add Spanish subtitles and export the SRT file."